**Q: I sent a batch of follow-up texts from GoHighLevel yesterday. How do I find out through Claude whether they arrived and whether anyone answered?**

The Lead Follow-Up for GoHighLevel plugin from MakeBox has a skill for this called `check-follow-up-results`. It shows three things about your GoHighLevel follow-up messages: which ones were delivered, which ones failed, and who wrote back. The skill's description says to use it when someone asks whether leads replied, whether an SMS was delivered, or how the follow-ups went. A question such as "was my SMS delivered?" or "did they reply?" is the kind it is meant to handle.